**Checking audio state, video state and frame rate in the Zoom Video SDK for Windows**

The frames-per-second value of a video source capability is stored in a field named `frame`, beside `width` and `height`, in `VideoSourceCapability`. Whether video is transmitting and whether a camera is available are reported by `isOn` and `hasSource` in `ZoomVideoSDKVideoStatus`. Mute state, audio connection and audio type live in `ZoomVideoSDKAudioStatus`, which the Zoom plugin's Windows reference in Anthropic's knowledge-work-plugins repository declares as:

```cpp
struct ZoomVideoSDKAudioStatus {
    bool isMuted;
    bool isAudioConnected;
    ZoomVideoSDKAudioType audioType;
};
```